Before installing a chat integration on his laptop, Devraj, a site reliability engineer, wants to know what its setup helper may touch and which commands it understands.

For the Discord plugin in Anthropic's `claude-plugins-official` repository, the `/discord:configure` skill declares its allowed tools at the top of the file:

```yaml
allowed-tools:
  - Read
  - Write
  - Bash(ls *)
  - Bash(mkdir *)
```

Its behavior depends on the argument passed. With nothing after the command, it shows status and guidance. With a token, it saves the Discord bot token. With the word `clear`, it removes the token:

```
/discord:configure
/discord:configure <token>
/discord:configure clear
```

Devraj can therefore start with the bare command to see the current state before he saves or removes anything.